A broken Amazon S3 bucket can look fine in the Admin API. In the Enterprise Frontier Safeguards beta, where an organization can use its own bucket as customer-owned storage, a daily check that ends without a result changes neither `healthy`, which reports whether the latest check passed, nor `last_checked_at`, which reports when it ran. An old `true` can therefore outlast the failure. To catch the problem, send requests and see whether new objects keep arriving in the bucket under `slab/` or `safeguards-data/slab/`.